Who actually answers when Python code written by Claude asks for data from a tool like `query_database`? The developer's application does. The sandboxed script halts at the function call, and the Claude API hands your client a `tool_use` block describing the request. Your side runs the tool and returns the result, which is the only thing that lets the script continue. This handoff is part of programmatic tool calling, the feature that lets Claude invoke tools from the code execution tool at version `code_execution_20260120` or above.